Anthropic's code execution tool for the Claude API is a server-side tool. When a supported model such as `claude-opus-5-6` issues a Bash command or a file operation through it, the API carries out the command and hands the output back to Claude before the request ends. The calling application does not run that code and does not reply with `tool_result` blocks for it. One case delays the output: when Claude calls one of the developer's client tools alongside code execution, the code execution result is returned in a later response.